One cracked bracket has turned up at final assembly. The production manager would like the report to say one part, or at most one tray, but the lot records for that week have gaps.

Anthropic's Claude for Manufacturing plugin includes `ncr-writeup`, a skill that writes the nonconformance report (NCR) and works out the suspect quantity, meaning how many parts may share the defect. It tells Claude to scope that quantity from the work order quantity, the lot and the production window, to reason explicitly from the suspected mechanism outward, and to state the assumption. Where traceability is incomplete, the scope widens and the report says why. Claude is never to narrow it to make the number look better. The manager's gaps therefore push the figure up, with an explanation attached. The skill points to `reference/scope-and-containment.md` for this step.